Claude Opus 4.6 and the other Claude models numbered 4.6 or lower can return a 400 error on Amazon Bedrock (`bedrock-runtime`) when sent API version `2026-10-21`, the latest Anthropic SDK's default. Java projects therefore declare the SDK on the 2.x line. In Maven, both dependencies use group `com.anthropic` and the range `[2.0.0,3.0.0)`. The Gradle form names the same pair, `anthropic-java` and `anthropic-java-bedrock`:

```groovy
implementation("com.anthropic:anthropic-java:2.+")
implementation("com.anthropic:anthropic-java-bedrock:2.+")
```